**Q: I built a security-review agent with its own prompt and MCP servers. If my lead agent hands work to it in Claude Managed Agents, does it get forced onto the lead's model and tools?**

No. An agent that you created earlier and then list in the lead's `multiagent` block is called a predefined agent, and it keeps its own configuration. Your reviewer runs with the model, system prompt, tools, MCP servers and skills from its own definition.

With the `multiagent_20261001` type, list it in `subagents.predefined_agents` so the lead can delegate to it, or in `workflows.predefined_agents` so a dynamic workflow (a program that runs many agents in the background) can use it. Managed Agents is in beta under the header `managed-agents-2026-04-01`, and this `multiagent` type is unavailable on Amazon Bedrock.